# Decision guide: four browser tools in the Claude Messages API

The browser toolset of the Claude Messages API gives each action its own tool, input type and tool use block, which is the object that represents a call. These questions identify which of four tools fits a goal.

**Is a blank tab needed?** That is the job of `new_tab`. It opens a new, empty tab and returns the tab_id of that tab. Its types are `BrowserNewTabInput` and `BrowserNewTabToolUseBlock`.

**Should the pointer change position with no click?** `mouse_move` moves the pointer to a viewport coordinate without clicking. A viewport coordinate is a point in viewport pixels, in the same frame as a full-viewport screenshot. The types are `BrowserMouseMoveInput` and `BrowserMouseMoveToolUseBlock`.

**Is a middle-click required?** `middle_click` performs one, using `BrowserMiddleClickInput` and `BrowserMiddleClickToolUseBlock`. The location can be given in two ways: as a viewport coordinate, or as an element identified by reference. A reference, such as "ref_7", comes from a prior `read_page` or `find` result.

**Is the goal to see what a tab logged?** `read_console`, with input type `BrowserReadConsoleInput`, returns log entries, errors and warnings, one line per entry. The output covers what accumulated since the driver attached to the tab and since the last read. One caution applies: when the tab predates the attach, an empty result does not mean the tab had no traffic.

| Goal | Tool |
|---|---|
| Open an empty tab and get its tab_id | `new_tab` |
| Reposition the pointer without clicking | `mouse_move` |
| Middle-click a point or a referenced element | `middle_click` |
| Read console logs, errors and warnings | `read_console` |